A candle maker has kept the same price on her soy candles for two years. Sales have slowed, and she can't tell whether she is charging too much or leaving money on the table.

Her question matches the `compare-prices` skill, one of six skills in the Claude marketplace plugin Competitor Shop Tracker for Etsy. The skill compares the seller's price with the prices of top Etsy listings for the same kind of product. For her, the comparison is between her candle's price and the prices on top Etsy listings for that kind of candle.

The skill is meant for when a seller asks what others charge, or whether their price is too high or too low. With the plugin added to Claude, asking whether her candles are priced too high is the kind of request that `compare-prices` is meant for.